"What if it asks for something I never built?" A developer making a weather-station page reader on `claude-sonnet-5-5` has no JavaScript execution in his browser code, and he has begun writing placeholder methods for every missing action so that the agent can't crash.

Those placeholders aren't needed with the browser toolset class, in beta in the Python and TypeScript SDKs. His driver subclasses `BetaAbstractBrowserToolset20260801` and overrides just the members, or browser actions, that it supports. An unimplemented member such as `javascript_exec` is sent to the API as disabled. Should a call for it arrive from Claude anyway, the SDK answers with an error and the run carries on.

One caveat applies if he overrides `execute`: the SDK then treats every member as implemented, so he must disable the ones he can't serve through `configs`.